**Choosing the right TRES Finance skill for ERP setup, explanations and imports**

Three tasks sit close to invoice and bill matching in TRES but are handled elsewhere in the TRES Finance plugin. A user who wants an explorer link brought into the ledger needs `tres-explorer-tx-to-ledger`. For a narrative account of a transaction, the skill to use is `tres-tx-story`. Setting up or revoking the connection to the ERP accounting system is the work of `tres-settings-management`. These redirections are listed as out of scope in the matching skill, `tres-invoice-bill-matching`.